**Where the task goes and where the configuration goes**

An agent built with the Claude Agent SDK is given a description of the job and settings for how it runs. The job description, from which Claude decides what tools the work calls for, is passed to `query` as `prompt`. The settings travel separately in `options`. In TypeScript both are fields of the object handed to `query`; in Python they are keyword arguments.

```typescript
query({
  prompt: "Review utils.py for bugs that would cause crashes. Fix any issues you find.",
  options: {
    allowedTools: ["Read", "Glob"],
    permissionMode: "acceptEdits"
  }
})
```